Reading a Skills API URL on Claude Platform from left to right shows how deep the request goes. A path that stops at `/v1/skills` or at `/v1/skills/{id}` deals with skills themselves. A path that continues with the segment `versions` has moved one level down, to the versions nested under that skill: `/v1/skills/{id}/versions` covers them as a group, and `/v1/skills/{id}/versions/{version}` picks out one. These four paths form the two-level layout of the Skills API, with skills on top and each skill's versions below.